# Which layer checks a value? Schema limits in Claude structured outputs

Structured outputs on the Claude API make Claude's response follow a JSON Schema, but the feature implements only part of that standard. Quantity limits, whether on a number, a list or a string, are where the gap is widest, and each kind behaves differently.

**Numbers.** Numerical constraints such as `minimum`, `maximum` and `multipleOf` are refused. The request fails with a 400 error that carries details about the problem. Most SDK helpers can transform a schema that contains unsupported constraints.

**Arrays.** One constraint is available: `minItems`, set to 0 or 1. A schema can therefore demand a non-empty list. Asking for three items or more, or adding any other array constraint, brings a 400 error.

**Strings.** `minLength` and `maxLength` raise no error, and they also have no effect. The API takes them and does not enforce them.

**Pydantic's keywords.** Pydantic is a Python data modeling library. Its `ge`, `gt`, `le`, `lt`, `multiple_of`, `max_digits` and `decimal_places` are not JSON Schema keywords, and neither is `example`. Position decides their fate. On an object, or next to `anyOf` or `$ref`, they cause a 400 error. Anywhere else they are accepted and left unenforced.

A rejected keyword announces itself on the first request. An unenforced one stays quiet until a bad value arrives, so limits of that kind belong in application code:

```python
def check_review(review):
    if not 1 <= review["stars"] <= 5:
        raise ValueError("stars out of range")
    if len(review["headline"]) > 80:
        raise ValueError("headline too long")
```

Some rules and limits differ on Claude 5.5 and earlier models.